Consider a fleet that mixes bare-metal hosts, virtual machines and Kubernetes pods, all needing Claude API access. If each runs SPIRE Agent, the same approach covers them all: Workload Identity Federation (WIF) with SPIFFE. Now consider a separate Kubernetes cluster where SPIRE was never deployed. Its workloads can present the projected service-account tokens native to the cluster instead, which is the path called WIF with Kubernetes.